**Specification: the write operations of a plugin release tool**

This internal tool drives the Plugins API for an organization-owned plugin in a `manual` marketplace of a Claude Enterprise organization.

**Credentials.** Both commands below need `write:plugins`, a scope limited to the organization where the key was created. With linked organizations, create the key in the one holding the plugin. If the tool also resolves group IDs through `GET /v1/organizations/rbac_groups`, it needs `read:rbac_groups`, either on that same key or on a separate key used for the lookup.

**Command `serve`.** It sends `POST /v1/organizations/plugins/{plugin_id}` with `{"served_version_id": "<version ID>"}`. No separate rollback endpoint is involved; only the ID varies.

| Situation | ID to send |
| --- | --- |
| A new build is promoted | The new version's ID |
| Rolling back | An earlier version's ID |
| Nothing promoted this run | The version the tool wants served, from its own record |

The command must run at the end of every pipeline run, including when that version is already served. Success renews the pin (which keeps uploads from being served automatically) through the API and cancels any wait. The tool saves each ID it sets and never borrows the current `served_version_id`, which might name a version saved in claude.ai.

**Command `open-to-all`.** It sets the organization-wide installation setting with the Python SDK:

```python
client = anthropic.Anthropic()

setting = client.organization.plugins.installation_settings.update(
    "organization",
    plugin_id="plugin_01Hq3vX8kZcN2mB7pR4tY9wL",
    installation_preference="required",
)
print(setting.plugin_id, setting.installation_preference)
```

The tool warns the operator first: after this call the plugin stops inheriting its marketplace's default, until the organization-wide setting is removed.